**Once I've answered a call with "running," am I done until the API asks for the output?**

No, and the API won't come asking. With async tools on the Claude Messages API, sending a `tool_result` with `status: "running"` only tells Claude that the call is still open. Four responsibilities stay with your application:

1. It executes the slow work, such as the build or the remote job.
2. It maintains its own list of calls that are still running.
3. It does the waiting.
4. It sends each `tool_result` as soon as that result is ready.

The API reads call state only from the conversation, and it has no timer or open connection for your job. Until your code puts a call's final result in `messages`, that call remains running.